**Prompts that pass and fail the QuickDesign pre-generation checklist**

The QuickDesign skill in the anthropics/claude-plugins-community repository has a guide on passing several reference photos to `nano-banana-2` for image edits and to Seedance 2.0 R2V for video. References are numbered in the order they are submitted, so the first becomes `@Image1` and the second `@Image2`. Three items on the guide's closing checklist deal with the wording of the prompt, and each separates a passing draft from a failing one.

| Check | Fails | Passes |
|---|---|---|
| Labels | An attached image is never named in the prompt | `"@Image1 holds @Image2 / @Image3 in her right hand."` |
| Redundant prose | "beige sneaker with suede toe and ripstop body" written alongside the product photo | The product is named by its label, and prose covers action and setting |
| Opening verb | `Compose a frame...` | `Edit @Image1: ...` |

On labels, Claude is told to confirm that each attached reference appears in the prompt under its `@ImageN` name. The guide's reasoning is that attachments alone give the model no instruction on how to use them.

On prose, the checklist asks whether the text is describing things the references already show. If it is, Claude cuts it and lets the references do the work, because the guide holds that verbose prose dilutes the reference signal.

On the opening verb, Claude checks that the prompt is edit-style rather than compose-style. According to the skill, a compose-style prompt triggers regeneration and loses the avatar's authenticity. The guide says this happens with `nano-banana-2` even when several references are attached: a prompt opening with "Compose a vertical 9:16 frame..." yields a fresh AI-look image instead of an edit of the avatar.